**I assumed Anthropic checks the country and account details on a user profile. Can I treat what comes back from the Claude API as verified?**

No. The `external_user_details` object on a returned `BetaUserProfile` (the beta record of an end customer your platform serves through the Claude API) holds details as your platform states them, and Anthropic does not verify them. All seven fields are present in the object, and each is `null` until your platform supplies a value:

```json
"external_user_details": {
  "account_status": "active",
  "country": "US",
  "email_hash": null,
  "entity_type": "business",
  "name_hash": null,
  "onboarded_at": "2024-11-02T08:15:00Z",
  "reference_id": "user_12345"
}
```

Here the platform never sent `email_hash` or `name_hash`, so both read `null` instead of being omitted. The whole object is absent under the legacy `user-profiles-2026-03-24` and `user-profiles-2026-08-18` beta headers.